# Three companies weigh Linked billing

Linked billing shifts the cost of Claude usage in a product to that product's customers, who pay through their own Claude organization. The developer first sets the product up once as an OAuth app in the Claude Console. The feature is in beta on the Claude API.

**A startup on prepaid credits.** It pays Anthropic directly, which satisfies the billing requirement. Its engineer lacks the Admin role in the Claude organization, however, and every setup step requires that role. Someone with Admin has to do the setup.

**A vendor billed through a cloud marketplace.** It can't bill customers with Linked billing. Only organizations that pay Anthropic directly for API usage, by prepaid credits or invoiced billing, qualify.

**An invoiced firm with a flagship product.** Invoiced billing qualifies. Its question is risk. Linked billing apps rely on Claude Platform OAuth, a Beta Service, meaning prerelease software offered under the firm's agreement with Anthropic (such as the Commercial Terms of Service) and the Service Specific Terms. Endpoints, parameters, and behavior can change while the beta lasts, and the service might not be suitable for production use.

The two eligible companies also compare their model against the supported list:

`claude-fable-5-2`, `claude-mythos-5-2`, `claude-fable-5-1`, `claude-mythos-5-1`, `claude-fable-5`, `claude-mythos-5`, `claude-mythos-preview`, `claude-opus-5-6`, `claude-opus-5-5`, `claude-opus-5`, `claude-sonnet-5-6`, `claude-sonnet-5-5`, `claude-sonnet-5`, `claude-haiku-5-5`, `claude-haiku-4-5-20251001`, `claude-opus-4-8`, `claude-opus-4-7`, `claude-opus-4-6`, `claude-sonnet-4-6`, `claude-opus-4-5-20251101`

The startup runs `claude-haiku-5-5` and the firm runs `claude-opus-4-8`, and both IDs appear there.